During review of a pull request, a teammate notices that the onboarding script creates customer records with only the default fields. Their company sells metered access to Claude through its own API for game studios, and it wants each studio's Claude account to pay for its traffic.

The fit is Linked billing, in beta on the Claude API, where a customer approves your OAuth app and their Claude organization becomes connected to one of your user profiles. Resellers have one extra step at profile creation. An organization that resells API access also includes this field when it creates the customer's profile:

```json
"access_type": "passthrough"
```

The script's default is wrong for this business, because omitting `access_type` produces an `application` profile. Add the field to the request that creates each studio's profile. Parameters and behavior can change while the feature is in beta.